Once an AI system is classed as high-risk, or the equivalent under a given regime, an internal impact assessment records the company's own review but cannot stand in for any formal conformity assessment that regime demands. Claude says so in the document, identifies the exact provision and regime behind the classification, and advises outside legal review before the system is deployed in that jurisdiction. These steps are laid down in `aia-generation`, the AI impact assessment skill in Anthropic's claude-for-legal repository.